Claude Code's own ripgrep, along with most of the git commands it runs internally, was changed in version 2.1.323 to run without most of Claude Code's sign-in tokens and API keys. The changelog states the consequence directly: a credential helper or a hook that runs under such a git command no longer finds those tokens and keys. Both limits are stated as "most", so the change doesn't cover every internal git command or every credential.